Which beta enables compaction for an agent on the Claude SDK tool runner (itself in beta, and able to stream)? It depends on the approach. If you want to pick the moment yourself, through `compact_before_next_turn()` or `compactBeforeNextTurn()`, the beta is `compact-2026-09-04`, on the models and platforms that support on-demand compaction. If you want the server-side route, add a `compact_20260112` edit in `context_management` and use `compact-2026-01-12`. That second route is called server-side compaction.